`work.data.type != "session"` is the condition for skipping an item when your own orchestrator dispatches containers for a self-hosted Claude Managed Agents environment. The SDK worker's `handle_item` makes this check automatically, so the explicit test matters for code that launches containers directly from the Python work poller:

```python
async for work in client.beta.environments.work.poller(
    environment_id=environment_id,
    environment_key=environment_key,
    auto_stop=False,
):
    if work.data.type != "session":
        continue
    ...  # start a fresh container for this session
```